# Handoff note: our screen-automation service on Amazon Bedrock

Welcome to the project. The service uses computer use, the feature that lets a model operate a computer through a tool, and we are moving it from Claude Haiku 4.5 to Claude Haiku 5.5 on Amazon Bedrock. Here is what you inherit.

**What runs today.** The Claude Haiku 4.5 integration declares `computer_20250124` and sends the `computer-use-2025-01-24` beta header. That tool can't come along, because Claude Haiku 5.5 returns a 400 error for any request that declares it.

**The two routes open to us.** Because we are on Amazon Bedrock, Claude Haiku 5.5 gives us a choice:

1. The `computer_toolset_20260801` toolset. We drop the old beta header, replace the `tools` entry with the toolset, and work through the request and agent-loop changes listed for the migration from `computer_20251124`.
2. The `computer_20251124` tool, sent with the `computer-use-2025-11-24` beta header, which Claude Haiku 5.5 also accepts on Amazon Bedrock.

**A catch on the first route.** The toolset has zoom switched on by default, and our virtual desktop has no zoom implementation. Until someone writes one, the entry has to disable it:

```json
{
  "type": "computer_toolset_20260801",
  "configs": { "zoom": { "enabled": false } }
}
```

**Something to evaluate.** Several of our jobs never leave a webpage; they fill in supplier order forms. Claude Haiku 5.5 supports the browser use tool, `browser_toolset_20260801`, for tasks of that kind. We could not use it before, since Claude Haiku 4.5 has no support for it, so any job still pinned to Claude Haiku 4.5 has to go without it.